The `review-pr` command of the pr-review-toolkit plugin includes an aggregation step that follows the work of its review agents. Once the agents complete, the command tells Claude to summarize their results in four groups:

- Critical Issues, which must be fixed before merge
- Important Issues, which should be fixed
- Suggestions, which are nice to have
- Positive Observations, which record what's good